**An implicit permission that one entry removes**

An animation studio has two tool servers for Claude Enterprise: a render-queue server deployed in the same Kubernetes namespace as the connection's pods, and an asset server on a separate machine. The developer drafts an outbound rule for the asset server only, since the render queue has always been reachable without one.

That draft would remove the render queue's permission. The egress policy in the Helm chart for an MCP tunnel in Claude Enterprise has a default rule that allows pods in the release's namespace, and the first `mcpServers` entry ends it. Every MCP server must then be listed in `values.yaml`, same-namespace ones included. An entry uses either labels, a namespace and a port, or a CIDR range and a port:

```yaml
networkPolicy:
  egress:
    enabled: true
    mcpServers:
      - {labels: {app: docs-mcp}, namespace: docs, port: 8080}
      - {cidr: 10.0.12.7/32, port: 9000}
```

Installs that don't use the chart's egress policy leave `networkPolicy` out.